# Pings, errors and new event types in a Claude Messages stream

A request to the Claude Messages API with `"stream": true` returns server-sent events (SSE), each with an event name and JSON data. Most events build the reply in a fixed order: `message_start` comes first, then content blocks, then at least one `message_delta`, and `message_stop` last. A content block opens with `content_block_start`, may receive several `content_block_delta` events, and closes with `content_block_stop`. Three other kinds of event can appear among these.

**Pings.** A stream may hold any number of `ping` events, scattered anywhere in the response:

```sse
event: ping
data: {"type": "ping"}
```

**Errors.** Occasionally the API reports a failure inside the stream. When usage is high, for instance, an overload can arrive as an event. The same condition in a non-streaming request would normally be an HTTP 529.

```sse
event: error
data: {"type": "error", "error": {"type": "overloaded_error", "message": "Overloaded"}}
```

**Types that do not exist yet.** The versioning policy allows Anthropic to add event types, so a consumer should deal gracefully with a type it does not recognize.

Who sees these events depends on how the application connects. Anthropic recommends the client SDKs for streaming mode. With an SDK, the `error` event never reaches application code: the SDK ends the stream, and an error goes to whatever code is reading it. A direct API integration has no such layer and must handle the events itself. One platform differs at the wire level, since the `bedrock-runtime` endpoint of Amazon Bedrock does not stream plain server-sent events.